# Choosing what a Claude Code mod's command returns

In a Claude Code mod, a command is added with `$.command.register` and answered by a JavaScript `command.run` hook. Its behavior is set partly by the registration and partly by the object the hook returns.

| Need | Where | What to write |
| :- | :- | :- |
| Show text to the user and Claude | Return value | `{ text }` |
| Show nothing | Return value | `{}` |
| Show text that Claude doesn't read | Return value | `{ text, isTextDisplayOnly: true }` |
| Run while Claude is working | Registration | `immediate: true` |
| Set the exit code of a `claude -p` run | Return value | `exitCode` |

**Text or silence.** Returned `text` prints in the transcript after the plugin's name, and by default Claude reads it. An empty object suits a command whose only job is to open a pane.

**Display-only text.** `isTextDisplayOnly: true` has three conditions: the hook doesn't call `next`, the registration has no `immediate`, and Claude Code is v2.1.326 or later. If any of them fails, Claude can read the text.

**Running mid-task.** `immediate: true` lets the command run while Claude is working. Because display-only text requires leaving `immediate` off, a single command has to choose between the two.

**Exit codes.** For a non-interactive run such as `claude -p "/standup"`, return `exitCode` as an integer from 0 to 255. The command must be the whole prompt, and the hook must return without calling `next`. Passing `--output-format stream-json` makes Claude Code ignore the field.